To recover your plugins after `claude plugin list` reports `installed_plugins.json could not be read and was rebuilt`, find out what the old file recorded and reinstall whichever plugins are now absent. Reinstalling falls to you, since Claude Code does not load the kept file again, and that file eventually ages out according to `cleanupPeriodDays`. The one to open is at the path the note prints, with a name of the form `installed_plugins.unreadable.<date>.<hash>.kept`.